**I'm writing our launcher for Claude Desktop on 3P and I like a clean environment. Can I drop the inherited variables and exec the Claude Code we installed ourselves?**

Avoid both. A corporate launcher for Code sessions should pass on the environment variables it receives. Strip them, and Claude Code misses some of the "Always applied" keys, while some Claude Code features that those variables switch off remain on.

As for the binary, the launcher contract says to run the Claude Code engine at the path Claude Desktop passes, not another copy. A launcher on an SSH host that has to run its own copy, such as one built into a container image, falls under separate version rules; a launcher on the device itself is accepted only with the version Claude Desktop passed.